**Who can submit to Claude's directory**

Submission to Claude's directory, which sends an MCP connector to Anthropic for review, is open to anyone on a paid Claude plan. Team and Enterprise plans carry an exception: on those, an Owner submits the connector. Submitting isn't the same as being listed, since the connector is published only after Anthropic approves it. Once published, people can find it in claude.ai, the desktop and mobile apps, and Cowork.